**Accounting for every normative requirement of an MCP proposal**

Each MUST/MUST NOT and SHOULD/SHOULD NOT statement in a Model Context Protocol (MCP) Standards Track proposal must end up in one of two places when its conformance scenario is submitted: paired with a check, or listed with a written reason for leaving it untested. The structured record holding those pairings is the traceability file, required by SEP-2484 (created 2026-03-27). These two rows show a tested SHOULD and an excluded MUST.

```yaml
requirements:
  - check: sep-1234-qux-present
    text: "SHOULD include `qux` when available"
  - text: "MUST retry on 503"
    excluded: "Requires fault injection; not currently supported by framework"
    issue: https://github.com/modelcontextprotocol/conformance/issues/N
```